**Q: Is HIPAA eligibility in Claude Managed Agents decided feature by feature? I'm wondering whether outcomes are treated differently from the rest.**

The status is the same across the product. Claude Managed Agents, currently in beta, is not eligible for HIPAA, and that applies to all Managed Agents sub-features. Outcomes are one of those sub-features: they let a session iterate toward a defined end result that a grader evaluates against a rubric. They are therefore not eligible either.

Leaving outcomes out and using other parts of Managed Agents doesn't change the answer, because every sub-feature shares the status. The applicable endpoints are `/v1/agents`, `/v1/sessions` and `/v1/environments`.